**Where do `claude_proj_` IDs come from? None of our project links contain one.**

They wouldn't. An ID starting with `claude_proj_` belongs to a classic claude.ai project, the kind that bundles chats, and it differs from the ID that appears in that project's claude.ai URL. For the Claude Enterprise project tag endpoints in the Admin API (beta), you need the `claude_proj_` form, such as `claude_proj_01KGp4eZNug9ri4kE35RSppq`. Three places provide it:

- a CSV export in claude.ai
- the Analytics API, for which your Enterprise Admin API key needs the `read:analytics` scope
- the Compliance API

Copying from the URL does work for projects in the new projects experience, whose IDs start with `chan_`.